**This is an organization-level setting, so my Admin API key should work for updating Google project data controls, right? I keep getting a 403.**

No, the Admin API key explains that error. The beta Update Google-Managed Project Data Controls endpoint in the Claude API answers an Admin API key with `403`, because it needs a credential that identifies a user or a service account. Two kinds qualify. One is an OAuth access token with the `org:admin` scope. The other is an organization-scoped API key belonging to a user or service account whose organization role can update these controls, which the `admin`, `owner` and `primary_owner` roles can.

Anthropic's example passes the credential as a bearer token:

```bash
-H "Authorization: Bearer $ANTHROPIC_API_KEY"
```